After a customer corrects the model number in an earlier message, an appliance-repair assistant on Claude Opus 5.6 returns a 400. The developer's workaround wipes the whole chat and makes the customer start over.

Much less needs to go. The error comes from the Claude API's history-editing check and names a position, `messages.N.content.M`, for the `thinking` block that is "bound to a different conversation". Recovery means removing that block plus every thinking block after it, then retrying once.

One exception widens the cleanup. If the history holds `role: "system"` messages, or two messages in a row with the same role, every thinking block must be stripped, not just the named one and its successors. The assistant should check for both patterns before choosing. This rescues the conversation; the lasting fix is to stop editing earlier messages.